A biologist at a university, or a scientist at a nonprofit, may want to use Claude through the API without paying for it out of a research budget. Free API credits for that purpose are available through an application process, provided the work is high-impact science on a topic that Anthropic regards as high priority. Biology and the life sciences receive special attention. The initiative that awards these credits is called Anthropic's AI for Science Program.